**Seeing each member's spend limit and spend so far in the Claude API**

To find out which spend limit is in effect for each member of an organization, and how much each member has spent in the period to date, a caller of the Claude API needs one endpoint. Both figures are listed per member in response to a GET request on this path:

```
GET /v1/organizations/spend_limits/effective
```

Anthropic's API reference names this operation List Effective Spend Limits and describes it as follows: "List each member's effective spend limit and period-to-date spend."